**Q: Who ends up in `pr/approved_by`? I figured it was everybody who clicked approve at some point, Claude included.**

A: It's narrower than that. In a Claude Approvals condition, `pr/approved_by` holds the accounts with write access that approved the current diff, and it leaves out authors and Claude. A bot counts only if the people list on the right of the condition, which names the accounts to match, includes it. This override in `.claude/approvals.yml` takes effect when someone from a given team has approved:

```yaml
    verdict: { claude: comments, seats: 2 }
    override:
      - { if: "ANY pr/approved_by = acme/security", verdict: { claude: comments, seats: 1 } }
```

The fact also takes `= empty` and `!= empty`. Those two forms have no `ANY` or `ALL` in front, as in `"pr/approved_by != empty"`.